`disable_parallel_tool_use`, a field of the Claude API's `tool_choice` object, yields exactly one tool call when it is `true` and the `tool_choice` type is `any` or `tool`. These two types work only on models that support forced tool use; models without it return a 400 error. With `any`, the object looks like this:

```json
{"type": "any", "disable_parallel_tool_use": true}
```